**The merged summary from `--load-workers`**

A `--load-workers` run in the MCP Inspector CLI ends in one summary carrying an extra `"workers": n` field. The CLI builds it by exactly merging each worker process's counts, error tallies and latency histograms, and thresholds and baselines are evaluated against that merged result. Rate grids are offset so the workers interleave into a single even spacing, and the per-call placeholders `{{seq}}` and `{{worker}}` never repeat across workers. Progress lines are less precise: they show the slowest worker's p50 and p99, whereas the final latencies are exact.